**How to prepare your organization to offer Enterprise Frontier Safeguards on Claude Platform**

Enterprise Frontier Safeguards (EFS), offered to your customers as a beta, keeps their safety data in a bucket held by you or by them. The path from interest to a working setup runs as follows.

1. **Confirm that your company can use EFS.** If it hasn't been approved for its own use, submit an application for EFS before anything else.
2. **Ask for approval to offer it.** Anthropic must approve your company to offer EFS to customers. Your Anthropic account team handles the question; companies without one contact the Anthropic sales team.
3. **Check for protected health information (PHI).** On Claude Platform, accepting the terms grants EFS access only to organizations that don't process PHI. Having a Business Associate Agreement (BAA) with Anthropic leaves that rule unchanged.
4. **Do the one-time organization setup.** Accept the terms, connect your bucket, and create your workspaces. You do this once.
5. **Plan workspaces around EFS coverage.** When a workspace has EFS on, EFS applies to every request in it. You can optionally add a customer-managed key, which encrypts that workspace's data.

These setup steps are the standard ones. If you serve Claude through Amazon Bedrock, use Bedrock's own process to apply and set up EFS. If you use Claude Models on Google Cloud (Google managed), follow the Google Cloud setup steps for platforms instead.